A sceptical trial statistician asks whether a forecast's estimate of the drug's true effect rests on one line of reasoning or on several that agree.

The figure `anchor_convergence.png`, requested by the sim_finalize prompt of the Clinical Trial Forecast skill in anthropics/life-sciences, is meant to show this. It plots the independent ways the model or the evidence sheet arrives at the true effect, such as the phase-2-translation distribution, the class/reference-class readthrough, or a mechanism-based construction. Each appears as a horizontal point-and-interval bar on the effect scale, with the simulation's median marked and the convergence corridor shaded. The prompt also covers the case where only one construction exists. Claude then puts four things on the same axis instead: the phase 2 point estimate, the shrunk estimate, the attenuated true-effect distribution and the design assumption.